**What's Mantic? I saw the name among the things you can add to Claude.**

Mantic is a listing in the Claude marketplace, where it carries the tagline "Explore judgemental forecasts" and has an "Add to Claude" button. Its subject is forecasting. According to the listing, Mantic helps users do five things: find forecasting questions, inspect probabilistic forecasts together with the reasoning behind them, explore curated dashboards, review historical forecasts, and examine cumulative probability distributions. A probabilistic forecast expresses an outcome as a likelihood, and a cumulative probability distribution gives the chance that a quantity falls at or below each value. That description of what Mantic offers comes from the listing itself.